# Preflight checklist for the first Terraform run on GitHub Actions

Work through this list before a GitHub Actions job runs the Anthropic Terraform provider against the Claude API with Workload Identity Federation.

- [ ] **A service account, an issuer, and a rule exist.** They can come from the regular federation setup or from Terraform. For the Terraform route, someone signs in with `ant auth login --profile admin --scope org:admin` and applies the three resources one time at a terminal.
- [ ] **The job writes its identity token to a file.** The guide for your identity provider shows where the token originates.
- [ ] **A federation profile is saved as `configs/<name>.json` in the configuration directory.** It identifies the rule, service account, organization, and token file. For a rule that spans several workspaces or all of them, it also sets `workspace_id`.
- [ ] **`ANTHROPIC_PROFILE` equals `<name>`.** A profile saved as `configs/ci.json` is selected with `ANTHROPIC_PROFILE=ci`.
- [ ] **The job relies on the profile, not on the federation environment variables.** `terraform apply` opens one connection to plan and another to apply. By default, the API accepts a GitHub Actions identity token just once. The profile saves the access token that the second connection needs, and without it the apply fails.
- [ ] **Neither `ANTHROPIC_API_KEY` nor `ANTHROPIC_AUTH_TOKEN` is exported.** Either one beats the profile with no warning. The exception is a provider block with `profile` set, which ignores all other credentials in the environment.
- [ ] **The provider block contains no key or token.** Whatever is written there is copied into plan files.